**Q: How should I word the instructions for a Claude Managed Agents coordinator that can spawn copies of itself? I want it to split work sensibly.**

Say it in the `system` prompt, covering when to delegate, how to size each task and what to do with the results. Wording like this works for an agent whose roster is `{"type": "self"}`:

```python
system="You are a research assistant. When a request splits into independent sub-questions, delegate each to a copy of yourself, one self-contained task per copy, then verify and combine their reports."
```

The trigger is independent sub-questions, the unit is one self-contained task per copy, and the coordinator keeps the job of verifying and combining. The coordinator still decides when to use its delegation tools. If dynamic workflows are enabled, add a sentence on when to start a workflow run. This goes in the Python `client.beta.agents.create` call (beta).